Opportunities and Threats are parts 5 and 6 of the brief written by the competitive-brief skill in Anthropic's marketing plugin, found in the knowledge-work-plugins repository. Opportunities lists positioning gaps the user can exploit, messaging angles competitors have not claimed, audience segments competitors are underserving, and content or channel opportunities. Threats lists areas where competitors are strong and the user is vulnerable, trends that favor competitors' positioning, and recent moves that could shift the market.